Skills are an Anthropic feature that lets a user teach Claude their workflows once and then have Claude apply those workflows consistently. Anthropic described Skills this way on January 29, 2026, when it announced "A complete guide to building skills for Claude." A skill can be standalone, working with Claude's built-in capabilities, or it can enhance an MCP integration.